An administrator on a Claude Team or Enterprise plan may need to know how many tokens each developer used in Claude Code and roughly what that usage cost. One route is to open the organization's analytics settings and export the spend report, which breaks down token usage and estimated usage-credit spend by user and by model. The alternative is to configure OpenTelemetry export. The spend figures in the report are estimates.